The HighQ plugin for Claude lets administrators review audit history across HighQ sites and iSheets. Two of the tools on its Claude marketplace listing concern audits: `list_system_audit_events` and `list_isheet_audit_events`. As with the rest of the plugin, access is read-only and, according to the listing, always follows existing HighQ permissions.